Two colleagues at a software company are planning separate Zoom projects. Hana is writing a background job that works only on the company's own Zoom account. Marcus is building a hosted product that customers with their own Zoom accounts will connect to. They wonder whether they can share one approach to authentication.

The decision matrix in the OAuth flows guide of the Zoom plugin, a partner-built Claude plugin in anthropics/knowledge-work-plugins, sends them in different directions. Backend automation on your own account uses Server-to-Server (S2S) OAuth, whose grant type is `account_credentials`. A SaaS app for other Zoom users uses User OAuth, whose grant type is `authorization_code`. The grant type is the value sent as `grant_type` in the token request. What separates the two cases is whose account is involved: Hana's job acts on the company's own account, while Marcus's product acts for users who authorize it.